**I listed my server under `mcp_servers` in a Claude Managed Agents definition. Does the permission policy go on that same entry?**

It goes on a separate `tools` entry. `mcp_servers` declares the server, and an `mcp_toolset` grants the agent access to it, linked by name through `mcp_server_name`. The toolset's `default_config` holds the `permission_policy`:

```json
{
  "name": "Ops Agent",
  "model": "claude-opus-5-6",
  "mcp_servers": [{ "type": "url", "name": "github", "url": "https://mcp.example.com/github" }],
  "tools": [
    {
      "type": "mcp_toolset",
      "mcp_server_name": "github",
      "default_config": { "permission_policy": { "type": "auto" } }
    }
  ]
}
```

This example sets `auto`, the policy where the server evaluates each call, so calls to that third-party service can run without anyone reviewing them. MCP toolsets default to `always_ask`; keep that default unless the user asks for fewer approvals.